The D&B Hoovers connector gives users access to D&B data directly within Claude. Its Claude marketplace listing names the kinds of data included: company profiles, contacts, financials, news, trigger events, technologies in use and website visitor intelligence. The listing introduces these seven categories with the word "including" and describes them as "trusted D&B intelligence."